# Decision guide: does a call pass Claude Code's `hipaa-default` mod as the organization's?

In Claude Code, `hipaa-default` is the built-in mod (a plugin made of event hooks) that holds mods and settings hooks to an administrator's blocks and denies. The organization's own code passes, as `next.origin.isOrganizations` reports. Work through the caller type.

**Is the caller a settings hook?** If the hook is known as the organization's, it passes. If its owner could not be told, it is refused as a person's or a repository's hook would be. Under the `blocked-tool` rule, which acts on `tool.check` where `ceiling` is `deny`, such an `mcp_tool` hook is skipped while the call it guards continues, and the refusal names the tool.

**Is it a mod's `$.mcp.call`, `$.tool.call`, `$.agent.spawn` or `$.ui.ask`?** It passes when managed settings seated the mod in `prepend` or `append`, or when its delivered copy proves, as it made the call. These do not count:

- a seat from a person's own settings;
- a `requiredByOrganization` mark with nothing else.

The call is refused if a hook rewrote it, or if a script or a `Monitor` watch made it for the mod.

**Is it a built-in mod?** `blocked-tool` refuses its calls of a denied tool by any road, as it does a person's mod. File and process calls differ: for `$.fs.read`, `$.fs.list`, `$.fs.stat`, `$.fs.exists`, `$.fs.write`, `$.process.run` and `$.process.spawn`, a built-in mod passes as the organization's does, unless a hook rewrote the call. The bundled `sec-default` mod's `$.fs.stat` of a `.claude` folder, or of a settings file or `keybindings.json` inside one, also passes, as `next.origin.provenance` tells it.

**Did the organization block the connector?** Passing the mod does not settle the matter, because a blocked connector still refuses the organization's calls at its gateway.